# How to take a workspace off a telemetry destination's list with curl (Claude API)

A telemetry destination in the Claude API receives spans from workspaces, and its workspace list controls which ones. These steps remove one workspace from that list through `api.anthropic.com`.

**1. Gather the two IDs.** The request path needs two strings. Put the destination's ID, which begins with `tdst_`, in `DESTINATION_ID`; it fills the `destination_id` path parameter. Put the ID of the workspace being removed, which begins with `wrkspc_`, in `WORKSPACE_ID`; it fills `workspace_id`.

**2. Send the DELETE request.** The API key goes in the `Authorization` header as a bearer token:

```bash
curl https://api.anthropic.com/v1/organizations/telemetry_destinations/$DESTINATION_ID/workspaces/$WORKSPACE_ID \
    -X DELETE \
    -H 'anthropic-version: 2026-10-21' \
    -H "Authorization: Bearer $ANTHROPIC_API_KEY"
```

The `anthropic-version` header is an optional string for this endpoint. The command above sets it to `2026-10-21`.

**3. Read the confirmation.** When the removal succeeds, the status is 200 and the body is a `DeletedTelemetryDestinationWorkspace` object. With placeholder values in the ID fields, it looks like this:

```json
{
  "telemetry_destination_id": "telemetry_destination_id",
  "type": "telemetry_destination_workspace_deleted",
  "workspace_id": "workspace_id"
}
```

In a real response, `telemetry_destination_id` carries the destination's `tdst_...` ID and `workspace_id` carries the `wrkspc_...` ID of the workspace that came off the list. A script can compare those two fields with the values it sent and check that `type` equals `"telemetry_destination_workspace_deleted"`.

**4. Repeat for more workspaces.** The endpoint handles one workspace per request, so removing several takes one call for each.